**`grade_syntax`**

`grade_syntax(output, test_case)` is a Python function for code-based grading of Claude's output in a prompt evaluation. It reads `test_case["format"]` and picks the matching validator: `validate_json` for `"json"`, `validate_python` for `"python"`, and `validate_regex` for anything else. Each validator returns 10 for output that parses and 0 for output that fails.

```python
import ast
import json
import re

def validate_json(text):
    try:
        json.loads(text.strip())
        return 10
    except json.JSONDecodeError:
        return 0

def validate_python(text):
    try:
        ast.parse(text.strip())
        return 10
    except SyntaxError:
        return 0

def validate_regex(text):
    try:
        re.compile(text.strip())
        return 10
    except re.error:
        return 0

def grade_syntax(output, test_case):
    if test_case["format"] == "json":
        return validate_json(output)
    if test_case["format"] == "python":
        return validate_python(output)
    return validate_regex(output)
```